# Where Claude Code managed settings live

Claude Code managed settings are a policy that an administrator sets for Claude Code. They are distinct from the Claude Desktop configuration, even in an organization that runs Claude Desktop on third-party (3P). Some setup guides for Claude Desktop on 3P ask for a key or an environment variable in Claude Code's policy. In that case the administrator deploys it to the machine that the guide names, which can be a device, an SSH host, or a Windows Subsystem for Linux (WSL) distribution.

The first step on that machine is to find out whether it already has managed settings. Looking where Claude Desktop keeps its policy won't answer the question, because Claude Code uses its own locations.

| Platform | File | Other location |
|---|---|---|
| macOS | `/Library/Application Support/ClaudeCode/managed-settings.json` | A configuration profile for Claude Code |
| Windows | `C:\Program Files\ClaudeCode\managed-settings.json` | The `Settings` registry value under `HKLM\SOFTWARE\Policies\ClaudeCode` |
| Linux and WSL | `/etc/claude-code/managed-settings.json` | |

WSL shares a row with Linux. When a guide names a WSL distribution, the path to check is the one under `/etc/claude-code`, not the one under `C:\Program Files`.

A missing `managed-settings.json` does not prove that a machine has no policy. Files in a folder named `managed-settings.d`, in the same directory where `managed-settings.json` belongs, count as managed settings too. On Linux that folder is `/etc/claude-code/managed-settings.d`. A complete search therefore covers the main file, that folder, and, on macOS or Windows, the configuration profile or the registry value.